**Worked example: two agents and one shared resource in MCP**

Suppose two agents, A and B, coordinate through a plan document held by a Model Context Protocol (MCP) server as a resource. Each step below maps to work that the MCP Filesystems Working Group is chartered to specify. Apart from the current error code, the behavior is proposed or planned.

1. **Both agents look for the document, which is absent.** Today each receives the generic error `-32602` (Invalid Params). The group plans typed errors, so a client could recognize "not found" identically on every server.

2. **Both try to create it.** SEP-2571, the proposal titled Resource Submission for Agent Coordination, puts forward `resources/create` and `resources/delete`. The group plans to specify creation under a create-if-absent precondition, and "already exists" is among its example error types.

3. **Both edit it.** If B saves a version based on content that A has since changed, A's work disappears. This is a lost update, and the group's optimistic concurrency control item specifies how two writers avoid it. "Precondition failed" and "permission denied" are further example errors.

4. **A third client holds a cached copy.** The group plans to specify how filesystem operations interact with `notifications/resources/updated`, with `ttlMs` (time-to-live), with `cacheScope` (cache scope) and with the `lastModified` annotation.

5. **The plan has a binary attachment.** SEP-2532, Resource Streaming for Binary Content Delivery, proposes `resources/stream`.

Since SEP-2571 and SEP-2532 both extend the Resources primitive, the group aims to reconcile them into one coherent design.